**Q: If I understand it right, the Zoom Video SDK for Linux lets me pick the raw data memory mode separately for each kind of media, rather than having one setting for everything. Is that correct?**

A: Yes. `ZoomVideoSDKInitParams`, the struct passed to `IZoomVideoSDK::initialize` in the C++ Zoom Video SDK for Linux, has three separate fields for the raw data memory mode: one for video, one for share and one for audio. All three have the same type, `ZoomVideoSDKRawDataMemoryMode`:

```cpp
ZoomVideoSDKRawDataMemoryMode videoRawDataMemoryMode;
ZoomVideoSDKRawDataMemoryMode shareRawDataMemoryMode;
ZoomVideoSDKRawDataMemoryMode audioRawDataMemoryMode;
```

The video mode goes in `videoRawDataMemoryMode`, the share mode in `shareRawDataMemoryMode` and the audio mode in `audioRawDataMemoryMode`.